Protocol Sections 8 through 11 are saved in a file of their own when Claude runs Step 4 of Anthropic's clinical-trial-protocol skill, and joining every section into one document waits for Step 5. Section 9 draws on the results of the sample size calculation. After writing, Claude checks that the file was created successfully. In the anthropics/healthcare GitHub repository, the skill gives the path of this operations file as `waypoints/04_protocol_operations.md`.